**Q: I've written plenty of Next.js route handlers. What shape does the Zoom plugin use for the App Router endpoint that hands out Video SDK signatures?**

It is a single POST handler in `app/api/signature/route.ts`. In the example from the Zoom plugin (a partner-built Claude plugin in Anthropic's knowledge-work-plugins repository), the file exports an async `POST(request: NextRequest)` function. That function reads `topic` and `role` from `request.json()`, signs a Zoom Video SDK JWT, and returns it with `NextResponse.json({ signature })`.

```typescript
// app/api/signature/route.ts
import { NextRequest, NextResponse } from 'next/server';
import KJUR from 'jsrsasign';

export async function POST(request: NextRequest) {
  const { topic, role } = await request.json();

  const iat = Math.floor(Date.now() / 1000) - 30;
  const exp = iat + 60 * 60 * 2; // 2 hours

  const header = { alg: 'HS256', typ: 'JWT' };
  const payload = {
    app_key: process.env.ZOOM_SDK_KEY,
    tpc: topic,
    role_type: role || 1,
    version: 1,
    iat,
    exp,
  };

  const signature = KJUR.jws.JWS.sign(
    'HS256',
    JSON.stringify(header),
    JSON.stringify(payload),
    process.env.ZOOM_SDK_SECRET!
  );

  return NextResponse.json({ signature });
}
```